`computer-use-2025-11-24` is a beta header for Claude's computer use tool, which gives Claude screenshot, mouse, and keyboard control of a desktop. It is required when the model is Claude Opus 4.7, Claude Opus 4.6, Claude Sonnet 4.6, or Claude Opus 4.5. Those four models support computer use only through the `computer_20251124` tool version, and that version needs the header on every request. Beta headers open access to experimental features before they join the standard API.